How many options does each family give a Claude API developer who wants tools invoked from code in a code execution container? Haiku gives one, Claude Haiku 5.5. Fable gives three: Claude Fable 5.2, 5.1, and 5. Sonnet gives four with Claude Sonnet 5.6, 5.5, 5, and 4.6, matched by Claude Mythos 5.2, 5.1, 5, and Mythos Preview. Opus gives the most, with Claude Opus 5.6, 5.5, 5, 4.8, 4.7, 4.6, and 4.5. Together these 19 models form the Claude API's Messages API list for programmatic tool calling.